# How backend failures reach the model in a scaffolded commerce agent

The `/scaffold-commerce-agent` command, part of the commerce-builder Claude Code plugin in anthropics/commerce-agents, starts a shopping or merchant agent from a backend class whose methods call the store's systems. Methods that are not finished are stubs, and every stub carries a TODO. The executor is the layer that runs tool calls against that backend, and it decides what the model sees when a method raises.

By default, an exception turns into the executor's `unavailable_text`. The way around that default is `domain_error`, defined on `BaseToolExecutor` in `commerce-common/commerce_common/execution.py`, which maps particular exceptions.

Two mappings ship with the packages. `ShoppingToolExecutor` maps `NotOffered`, found in `shopping_agent/backend.py`, which covers a single item or seller the store does not serve while the system itself is on. `MerchantToolExecutor` maps `ChangeNotApplicable` from `merchant_agent/changes.py`. A port to another language or an executor subclass adds its own exceptions in `domain_error`, and it is handed to the agent, the SDK toolset, or `build_server` as `executor_class=`.

A guest asking for order history is one such case. The read needs a signed-in customer and the session is anonymous, so the backend raises an exception of its own, and `domain_error` tells the model to ask the customer to sign in.

Missing data follows a separate rule. When the platform lacks a figure, the backend returns `None` with a `note`, and never zero. Alerts and issues with no matching platform object are derived from stock and orders, or come back empty with a `note`. Gaps that affect the whole store are listed in `get_merchant_context`, in a `limitations` list of `DataLimitation`.